To show Claude a message whenever a regex matches, put the message in the markdown body of a file and describe the match in YAML frontmatter above it. Four key fields do that: `pattern` holds the regex, `event` the kind of event, `enabled` the true/false switch, and `name` a unique identifier.

```markdown
---
name: warn-console-log
enabled: true
event: file
pattern: console\.log\(
---

Console.log detected. Remember to remove debug logging before committing.
```

A file in this format, saved as `.claude/hookify.{rule-name}.local.md`, is a rule for the hookify plugin.